**Cloud scheduled tasks in Claude Code**

A cloud scheduled task runs Claude Code work in the cloud, on Anthropic-managed infrastructure by default. It needs neither your machine to be on nor a session to be open, and it persists across restarts. Two limits apply: it cannot access your local files, because it works from a fresh clone, and its minimum interval is 1 hour. MCP access comes from connectors configured per task, and permission prompts are handled by Auto mode by default.